**Q: I've run plenty of studies, and my habit is to cap the readout at a handful of findings even when I could list twenty. Does the synthesize-research skill take the same view?**

It does. Anthropic's synthesize-research skill, found in the product-management plugin, warns Claude to resist the temptation to synthesize too many themes, where a theme is a group of related observations drawn from across participants. The skill's position is that "5-8 strong findings are better than 20 weak ones." The same range appears in its outline for the synthesis, where Claude is told to aim for 5-8 major findings under Key Findings. Your habit matches the skill's preference for a short set of strong findings over a long list of weak ones.